Back when a crossword-clue editor adopted Claude Opus 5.6, its developer kept the previous model as the backup for declined requests. The upgrade ticket for Claude Fable 5.2 lists a single line to edit, the primary model ID.

The ticket is missing a second edit. A fallback model is the one that re-runs a request the primary model declined, and Claude Fable 5.2 has its own set of permitted fallback targets. When migrating from Claude Opus 5.6, a fallback setting that names `claude-opus-5-5` must be replaced with one of those targets. An explicit `fallbacks` list should contain only permitted models.

The developer can also set `fallbacks: "default"`, which uses the model Anthropic recommends for the refusal category. That parameter is in beta on the Claude API and Claude Models on Google Cloud (Anthropic managed) and requires the `server-side-fallback-2026-07-01` beta header.